**The skill groups of GrowthBook Skills**

GrowthBook Skills is a plugin in the Claude plugin marketplace. Its listing describes it as "Domain skills for the full GrowthBook feature flag, experimentation, and product analytics lifecycle." A feature flag is a switch that controls whether a piece of functionality is active, and an A/B test is an experiment that compares variants against chosen metrics. Three groups of skills show how the plugin divides this work.

The *flag management* skills act on individual flags. They create a flag with collision-safe key validation, a check that guards against a new key clashing with an existing one. They also toggle environments on or off and configure targeting rules, which determine who receives a flag. Progressive rollouts with metric guardrails belong to this group too, as does the handling of draft revisions and approvals.

The *experimentation* skills deal with test design. According to the listing, they walk a user through designing statistically rigorous A/B tests, beginning with hypothesis framing and metric selection and reaching sample-size estimation. At the end they hand off a launchable spec. Planning a test starts with the command `/growthbook:experiment-design`.

The *discovery* skills look across the whole flag inventory. With them a user can search, filter and audit flags, and they surface candidates for cleanup on the basis of staleness criteria. The command for finding and auditing existing flags is `/growthbook:flag-search`.